To include the left sidebar in the Claude Customer Support Agent quickstart, set `NEXT_PUBLIC_INCLUDE_LEFT_SIDEBAR` to "true". The right sidebar depends in the same way on `NEXT_PUBLIC_INCLUDE_RIGHT_SIDEBAR`. Because the comparison is strict equality with the string "true", any other value leaves the matching boolean false:

```typescript
const config: Config = {
  includeLeftSidebar: process.env.NEXT_PUBLIC_INCLUDE_LEFT_SIDEBAR === "true",
  includeRightSidebar: process.env.NEXT_PUBLIC_INCLUDE_RIGHT_SIDEBAR === "true",
};
```

These `includeLeftSidebar` and `includeRightSidebar` settings are defined in the project's `config.ts` file.